**Why do some rows in our skills report show a cryptic id where the skill's name should be?**

That is expected. In the Claude Enterprise Get Skill Usage endpoint (`GET /v1/organizations/analytics/skills`), every row has a `skill_name` string, but the string is not always readable. For user and organization skill types, and for skills delivered through plugins, it can be an opaque skill id, because usage reports generally withhold the names that people gave those skills. Look at `skill_display_name` on the same row: it carries a human-readable name when one can be resolved and is null otherwise. A dashboard can show `skill_display_name` when it has a value and fall back to `skill_name` when it does not.